An engineering manager at a logistics company notices that a pull request was merged even though Claude had left a serious finding on it. He had assumed that a bad result would hold the merge and that a clean result would count as a sign-off, and he now wonders whether something is broken.

Nothing failed. Code Review, which has Claude review GitHub pull requests on Team and Enterprise plans, posts inline comments ranked by severity and a check run, but a review on its own neither approves nor blocks the pull request.

What the manager wants is a rule linking the outcome of the review to human sign-off. For that he should use a Claude Approvals policy file, which sets who has to approve based on the review's result.